An operations lead at an engineering consultancy picked a European cloud region for the company's AI assistant and noted "all chats are in Europe". Then she remembered a consultant working from Singapore and a build server on another continent.

The cloud region is only one factor. For Claude Desktop on third-party (3P), the mode that routes inference through a configured provider, data residency on Google Cloud's Agent Platform or Amazon Bedrock is determined by three things:

1. The cloud region selected for inference and, on Amazon Bedrock, the prefix of the inference profile.
2. The physical location of the user's device, where conversations are persisted.
3. The physical location of any SSH remote session host, a machine where Claude Code runs sessions remotely. It sends that session's inference requests and stores its conversation.

Her note needs the consultant's laptop, plus the build server if it hosts SSH remote sessions.